`windows/ClaudeCode.admx` and `en-US/ClaudeCode.adml` are a pair of templates in the Claude Code MDM (mobile device management) examples, under `examples/mdm` in the anthropics/claude-code repository. They are used together, with Group Policy or with Intune's **Import ADMX**. The managed settings are written to this Windows registry value:

```
HKLM\SOFTWARE\Policies\ClaudeCode\Settings
```

The value has type REG_SZ and holds single-line JSON. Both files are community-maintained and may be unsupported or incorrect.